The BoldTrail plugin is a listing in the Claude marketplace that carries the tagline "Take action with BoldTrail". It connects Claude to a user's BoldTrail account so that the user can work their BoldTrail database in plain language. Through that connection, a person can ask Claude to do things such as find contacts, add notes, create tasks or book appointments with contacts.